Customers of an online tea shop began reporting errors at checkout on a Sunday evening. Wen, the shop's only engineer, was already chatting with Claude and wanted to see what was running in production and what the logs said, without switching between windows.

Wen had added the Railway connector from the Claude marketplace, which gives Claude the read access this calls for. Claude can list projects, services and deployments, check the live status of an environment, and pull three kinds of logs: build, deploy and HTTP. The purpose is to help debug production issues without leaving the conversation. The connector's tools include `list-projects`, `list-services`, `list-deployments`, `get-status` and `get-logs`. Wen can ask Claude for the shop's deployments first, then the status of the production environment, and then the HTTP logs for the service that handles checkout.